`interleaved-thinking-2025-05-14` is a beta header for the Claude Messages API. It applies to two models, Claude Haiku 4.5 and Claude Opus 4.5, and lets them use interleaved thinking, which is reasoning between tool calls. The header works together with extended thinking, a deprecated mode under which interleaving needs a beta. These two models have no other way to interleave, so both the beta and extended thinking are required.

```text
interleaved-thinking-2025-05-14
```